**Q: How long is the main file of the plugin-structure skill in plugin-dev, and what does it actually go through?**

The main file is SKILL.md, and the skill's README puts it at 1,619 words. It holds the core content of the plugin-structure skill, which is part of the plugin-dev toolkit for Claude Code plugins in anthropics/claude-plugins-official. Nine subjects appear in it: a directory structure overview, the fields of the plugin manifest (`plugin.json`), component organization patterns, usage of `${CLAUDE_PLUGIN_ROOT}` (the portable path reference), file naming conventions, the auto-discovery mechanism, best practices, common patterns and troubleshooting. More detailed material sits in separate reference and example files.